Once a matplotlib figure is drawn in the graphing skill of the claude-tag-data-viz plugin, it still needs its text frame and its output files. The frame consists of a bold title aligned left, a subtitle in a muted style, and a small caption giving provenance. The files are `stem.png`, `stem.svg`, or the two together, where `stem` is the name passed in, and their paths are returned to the caller. chartkit, the skill's helper module, handles the first job with `finish` and the second with `save`:

```python
finish(ax, title, subtitle, source)
save(fig, stem, formats, dpi)
```